After successfully archiving a federation issuer through the Claude API, a client receives JSON like this excerpt of the example 200 response:

```json
{
  "id": "fdis_01SDCCSbTxrXDpWc1phhtcfK",
  "archived_at": "2019-12-27T18:11:19.117Z",
  "issuer_url": "https://token.actions.githubusercontent.com",
  "name": "github-actions",
  "type": "federation_issuer"
}
```

The full example also contains `archived_by_actor_id`, `check_jti`, `created_at`, `created_by_actor_id`, `jwks`, `jwks_polling_disabled_at`, `max_jwt_lifetime_seconds`, `poll_status`, `updated_at` and `updated_by_actor_id`. This record of an external OIDC identity provider is the `FederationIssuer` object, the return value of the Archive Federation Issuer endpoint.